**Who do I contact at Anthropic about a Claude directory submission? I have one plugin and one MCP connector, and I'd like to send a single email about both.**

The two kinds of submission have separate channels, so use the one that matches each.

For the plugin bundle, open the plugin in the developer portal at claude.ai/directory/manage, open its menu, and select **Get help** or **Contact Anthropic**. You can also email `directory@anthropic.com`, but replies there can be delayed.

For the MCP connector, email `mcp-review@anthropic.com`.

Check each status before you write, since **Scanning** and **In review** mean Anthropic acts next and nothing is waiting on you.